**Two places to find "Delete" for a Claude project**

"Delete" for a classic Claude project is available in two places: the "Projects" page and the project's own page. Both routes start from a three-dot ("...") menu. On the "Projects" page the button is in the upper right corner of the project, and inside the project it sits next to the pin. Either way, you must click "Yes, delete" in a pop-up to confirm. The result is permanent, and archived projects need unarchiving first.